**Two things to check before trusting a summary**

Continuing a Claude message thread (beta) from nothing but its summary calls for two checks. Is the compaction block's `content` `null`? Proceed only if it isn't. Is `stop_reason` `"refusal"`? Then the messages given to that call were withdrawn by the SDK thread helper and belong in the next request. With usable content, start a new thread from the helper's params whose `messages` is one `assistant` message holding the block alone. Threshold compaction with threads runs on the Claude API, Claude Platform on AWS and Claude in Microsoft Foundry.